Whichever effort level a request uses, from `low` to `max`, Claude Opus 5.6 answers with a 400 error if the request tries to disable thinking. Adaptive thinking is always on for this model, so code brought over from an earlier model that ran without thinking must be edited. The offending value is `thinking: {"type": "disabled"}`, and the correction is to delete the whole `thinking` field from the Messages API request. C# and Go developers look for `Thinking`.